**So after my agent files a policy proposal in an OpenShell sandbox, it can go ahead and rerun the blocked request straight away to see if it works now, yes?**

No. Submitting a proposal is not the signal to try again. The openshell-policy-advisor skill, part of NVIDIA OpenShell's policy advisor guide and copied into the anthropics/claude-quickstarts repository, tells the agent to "retry only after approval with `policy_reloaded: true`."

The order matters for a request that failed with `policy_denied`. The agent submits its narrowest proposal to `http://policy.local/v1/proposals`, then waits on `/v1/proposals/{chunk_id}/wait?timeout=300`. It repeats the denied request once the proposal has been approved with `policy_reloaded: true`, and until that happens the skill gives it no go-ahead to retry.